**How messages travel in the MCP stdio transport**

The Model Context Protocol (MCP), in specification version 2026-07-28, defines a transport called stdio. The client starts the MCP server as a subprocess, and the two programs talk over that subprocess's standard streams. The server reads JSON-RPC messages from `stdin` and writes JSON-RPC messages to `stdout`.

Every message is a single JSON-RPC request, notification, or response. A newline marks where one message ends and the next begins, so each message occupies one line. A message MUST NOT contain embedded newlines, which rules out JSON that is pretty-printed across several lines.

The two directions do not carry the same kinds of message. A client writes only requests and notifications to the server's `stdin`, and it MUST NOT write JSON-RPC responses. The matching rule applies on the other side: a server MUST NOT write JSON-RPC requests to `stdout`. Server-to-client interactions are carried in `InputRequiredResult` replies, which belong to the pattern called Multi Round-Trip Requests. Requests therefore always originate with the client, and responses always originate with the server.

The transport has no header layer, so all request metadata travels inline in the JSON-RPC message body. The protocol version, the per-request capabilities, and the optional client identity are placed in `_meta.io.modelcontextprotocol/*` fields. The method name and arguments stay where JSON-RPC puts them.